Someone who wants to send an SMS, an RCS message, an MMS, or a Viber message from within Claude can find a Claude Marketplace listing for that purpose. The messages on all four channels go out through Infobip. That listing is called Infobip Message, and it names notifications and alerts, such as appointment reminders, as the work it was built for.